**Values of the on-demand per-file size limit in Claude Code**

The per-file size limit for instruction files that load on demand, such as a subdirectory `CLAUDE.md` or a path-scoped rule, depends on the session's context window and model:

| Context window | Model | Limit |
| :- | :- | :- |
| 200K | | 40,000 characters |
| 1M | Claude Opus 4.6, Claude Sonnet 4.6 | 200,000 characters |
| 1M | Later models | 150,000 characters |

Claude Code has applied this limit to on-demand files since v2.1.309.